`Model` is the Claude Tag setting that determines which model new sessions start on. It appears on the General tab of each Slack workspace's and channel's page in the admin console, and its choices come from the models the organization allows for Claude Code. A workspace or channel with no value of its own inherits the one from its parent scope, the level above it. For the whole organization, the value is set in the `Model` row on the main Claude Tag page.